Middleware in the Claude SDKs is code that runs around each request: once before the SDK sends it, and again after the response arrives. Developers can use it to run their own code at those two points. Client-side fallback, the beta Messages API feature that retries refusals on other models, is built on it. In Python, you pass it when creating the client:

```python
from anthropic import Anthropic, BetaRefusalFallbackMiddleware

client = Anthropic(
    middleware=[BetaRefusalFallbackMiddleware([{"model": "claude-opus-4-8"}])],
)
```